# Design note: what Claude apps gateway trusts in the AWS example

Claude apps gateway sits between Claude Code clients and a model upstream such as Amazon Bedrock. Anthropic's AWS example, meant for adaptation and not a supported production deployment, makes several choices about trust.

**Network position.** An internal Application Load Balancer (ALB) fronts the gateway on both Amazon ECS and Amazon EKS. `listen.trusted_proxies` in `gateway.yaml` therefore lists the CIDRs of the ALB's subnets, which trusts all hosts there as proxies. Two rules follow: the corporate CIDR allowed into the ALB must not overlap those subnets, and no untrusted workload able to forge client IPs through `X-Forwarded-For` should share them.

**Secret storage.** AWS Secrets Manager holds `gateway-jwt-secret`, `gateway-oidc-client-secret` and `gateway-postgres-url`. The JWT key is random:

```bash
aws secretsmanager create-secret --name gateway-jwt-secret \
  --secret-string "$(openssl rand -base64 32)"
```

While such a command runs, its literal argument is visible in the process table and audit/EDR logs. Shared or monitored hosts should read from a `0600` file with `--secret-string file://<path>`.

**Secret delivery.** The ECS task definition refers to each secret by ARN. EKS mounts them as files under `/secrets`, read as `${file:/secrets/...}`, next to a `gateway.yaml` mounted from a ConfigMap. External Secrets Operator or the Secrets Store CSI driver's AWS provider can source those Kubernetes Secrets from Secrets Manager, or `kubectl` can create them directly.

**Image identity.** The Amazon ECR repository uses immutable tags, so nobody can silently aim the deployed `<version>` tag at a different image afterward:

```bash
aws ecr create-repository --repository-name claude-gateway \
  --image-tag-mutability IMMUTABLE \
  --image-scanning-configuration scanOnPush=true
```